**Does Claude Sonnet 5.5 cache "better" than Claude Sonnet 5? The savings figure went up.**

The improvement comes from price. Anthropic re-priced the recorded tokens of three Claude Sonnet 5.5 triage sessions, each a 40-request conversation on the 5-minute prompt cache with no pauses. At list prices as of October 12, 2026, they averaged $0.51 USD, against $3.70 USD if every input token were billed at the input price: an 86% saving, or a factor of 7.3. Claude Sonnet 5 measured 83% on the same job.

Use Claude Sonnet 5.5's launch cache-read price of $0.20 USD per million tokens in place of the later $0.10 USD, and its saving drops to 82%. The lower cache-read price accounts for the rise.